Two files must stay on the host that runs an MCP tunnel stack built by the mcp-tunnels plugin: `data/ca.key` and `data/tls.key`. The rule matters when the CA is registered in the Claude Console from another machine, for example a laptop while the tunnel runs in a remote homespace. The single file that may be copied off is the ~1 KB PEM certificate `<deployment-dir>/data/ca.crt`, whose default location is `~/mcp-tunnel/data/ca.crt`.